**Reviewer's Checklist: Exclusion Criteria Drafted by the clinical-trial-protocol Skill**

Use this list to check Section 5.2 of a protocol drafted with the clinical-trial-protocol skill from Anthropic's anthropics/healthcare repository. Step 2 of the skill asks Claude for 15-30 numbered exclusion criteria in ten categories, lettered A to J. The expected count follows each name.

- **A. Prior therapy (3-5).** Look for a prior same or similar intervention; recent chemotherapy, targeted or investigational therapy with the washout period given; recent radiation to the target; recent major surgery; and recent immunotherapy or biologics.
- **B. Active infections (2-3).** HIV is excluded, or controlled HIV is named as acceptable. Active hepatitis B/C should specify testing and controlled status. Active systemic infection requiring IV antibiotics belongs here as well.
- **C. Pregnancy/nursing (1).** Pregnant or breastfeeding participants are excluded.
- **D. Intervention contraindications (3-5).** Expect hypersensitivity or allergy, prior severe reaction and conditions precluding safe administration. A device trial adds anatomical contraindications, while a drug trial adds class-specific ones, for example autoimmune disease for immunotherapy.
- **E. Cardiovascular (2-3).** Confirm that uncontrolled hypertension has a defined threshold. Recent myocardial infarction, unstable angina or coronary bypass surgery (CABG), and significant arrhythmia or QTc prolongation complete the category.
- **F. Other comorbidities (3-5).** The topics are severe pulmonary disease, active neurological disease (seizures, recent stroke), psychiatric conditions impairing compliance or consent, active autoimmune disease requiring treatment, and bleeding disorders or coagulopathy.
- **G. Concurrent medications (2-3).** Prohibited medications should be listed, chronic immunosuppressants excluded with exceptions, and concurrent trial enrollment excluded.
- **H. Other malignancies (1-2), I. Lab/functional (1-2) and J. Logistical (1-2).** Check that each category is present in the expected number.

The skill labels its output preliminary and says that professional consultation is required.